# Checklist: a Linux host starts no new Claude Code engines after a time limit was set

**Context.** On a Linux host used for Claude Desktop SSH remote sessions, `/etc/claude-desktop-ssh/settings.json` sets how long Claude Code engines may run with no connection from Claude Desktop (6.6395.0 or later on each connecting device). A valid file looks like `{"unattendedLimitMinutes": 60}`.

**Cause to suspect.** When this file breaks any of its conditions, the remote servers on the host (the processes that Claude Desktop connects to) start no new engines until root fixes it. In the meantime, each server goes on applying the limit that it already read. A server that read none applies only the 30-day limit.

**Check the value.**
- It must be a whole number of minutes without quotes.
- `0`, a negative number, a fraction, and an empty file are errors.
- Small and large whole numbers are adjusted: 1 to 14 count as 15, and anything above 43200 (30 days) counts as 43200.

**Check owner and mode.** Root must own the file and every folder above it. Other accounts must be able to read them but not write to them, as with `0644` on the file and `0755` on the folders.

**Check the file system.** The file and its parent folders belong on the machine's own disk or in the container's image. A network share doesn't qualify. Where SSH logins start in a container, the file goes in that container's own `/etc`.

**If the goal was to disable the limit**, don't write `0` or empty the file. Remove it as root on the host:

```bash
rm -f /etc/claude-desktop-ssh/settings.json
```